A site reliability engineer has been asked to review his team's plan for AI agents that will run for long stretches and handle heavy traffic. He wants to learn which choices helped other teams' agents survive real use, and which attempts failed.

Two teams discuss these subjects in Anthropic's on-demand webinar "Production-Grade Agents on Claude Sonnet 5: Live with Zed and ClickHouse." Zed and ClickHouse each explain how they use Claude Sonnet 5 for sustained, high-volume agent work. They cover what the model unlocked for them, the design decisions that made it hold up in production, and where it changed what they could ship.

Anthropic's page for the session also promises "honest reflections on what worked and what didn't," so the engineer can expect to hear about setbacks as well as successes.